**Code review: a nightly Managed Agents job in Go**

The pull request creates a Claude Managed Agents agent with the Anthropic Go SDK (beta API, `client.Beta.Agents.New`) and runs it overnight with no operator. It is described as a general-purpose coding helper. Four comments follow.

**1. Model field.** The draft has `Model: "claude-opus-5-6"`. `BetaAgentNewParams` expects a config struct there, not a bare string:

```go
Model: anthropic.BetaManagedAgentsModelConfigParams{ID: "claude-opus-5-6"},
```

**2. Web tools.** Both `web_fetch` and `web_search` have `Enabled: anthropic.Bool(true)`, and the commit message says "might be useful." These tools get enabled only if the described job requires the web. Nothing in this description does, and general-purpose agents keep them off. Please set both to false.

**3. Permission policy.** This part is correct. The agent toolset's `DefaultConfig` selects `auto`:

```go
DefaultConfig: anthropic.BetaManagedAgentsAgentToolsetDefaultConfigParams{
    PermissionPolicy: anthropic.BetaManagedAgentsAgentToolsetDefaultConfigParamsPermissionPolicyUnion{
        OfAuto: &anthropic.BetaManagedAgentsAutoPolicyParam{},
    },
},
```

The policy is available from Go SDK 1.72.0 onward, so check that the module version meets that minimum.

**4. Blanket approval (blocking).** With `auto`, a tool call can pause for approval, and the event loop in this change answers `allow` every time so the job keeps moving. Approving all paused calls is never acceptable. Since nobody watches this run, the loop has to answer `deny`.

Comments 1, 2 and 4 need changes before merge; comment 3 needs only the version check.